A beekeeping advice app on `claude-opus-5-6` resends refused questions to another model. Its owner would rather see a retry fail loudly than pay full price without noticing, because a silent miss would hide a bug in the retry code.

Fallback credit, a beta on Claude Platform (header `fallback-credit-2026-07-01`), lets a refused request be retried on another model without paying to cache the conversation twice. The retry carries the `fallback_credit_token` from the refusal's `stop_details`, and the redemption mode decides what a failed token check does.

In `strict` mode, the API answers with a 400 error and bills nothing, which is the loud failure this owner wants. In `best_effort` mode, the same failed check lets the retry through, and it is served at the normal price. An app that values getting an answer over getting the credit would pick `best_effort`.